Memory for one developer is a file-system problem; multi-tenant agent memory with audit trails is an infrastructure problem, with a different right answer. That distinction comes from someone who wrote his own local memory and dreaming systems, reasoning that the patterns amount to API calls and that an abstraction must be understood before it is deeply integrated. He is Twilio's Michael Carpenter, creator of the Claude Code-based Feature Factory, and he prefers building an MVP or core pieces and then integrating over the usual "build versus buy" framing.